**Decision guide: choosing a Claude Code security review feature**

When Anthropic launched automated security reviews in Claude Code on August 6, 2025, its stated reasoning was that code security becomes more critical as developers lean increasingly on AI to ship faster and build more complex systems. The `/security-review` command and the security review GitHub action both integrate review into existing workflows, to help catch vulnerabilities before they reach production. Which one to use depends on where the review should happen.

**If you want a review from your own terminal,** use the command. Update Claude Code to the latest version, then run it in the project directory:

```
/security-review
```

**If you want the terminal command tailored to you,** follow the documentation to customize your own version of it.

**If your team already has a CI/CD pipeline,** the GitHub action integrates with it and reviews pull requests.

**If false positives or already-known issues are a concern,** the GitHub action applies customizable rules to filter them out.

**If your team has its own security policies,** the GitHub action can be customized to match them.

**If you want flags raised without anyone asking for a review,** the GitHub action is again the fit. Anthropic reported one such case from its own code. An engineer had built a proxy system to enable secure management of internal credentials, and the action automatically flagged that the proxy was vulnerable to SSRF (server-side request forgery) attacks. Anthropic said it promptly fixed the issue.